Turning a rough research idea into a refined one takes four steps in Anthropic's Bio-Research plugin. Claude is instructed to help the scientist state the biological question, technical approach and novelty; decide which parameters are fixed (must stay constant) and which float (can adapt); list key assumptions and sort them into biological versus technological; and outline alternative paths, covering a Plan B if the primary approach fails and whether a design could succeed whatever the outcome. The scientific-problem-selection skill calls this Phase 5 of its Intuition Pumps workflow, Idea Refinement and Output.